# How to present the CAISey example to a new advisor

These steps follow the CAIS onboarding rules in Anthropic's Claude for Financial Advisors plugin. They describe what Claude is told to do during onboarding, once CAIS is connected, to show a new advisor what CAISey, CAIS's assistant, can answer.

**Send the question.** Use the `ask_caisey` tool and ask exactly this, changing no words: "What is an interval fund, and how do its repurchase windows work?" Omit `session_id`, so that the question starts its own thread.

**Tell the advisor what happened.** State that CAISey was asked, and that the question now sits in the advisor's CAISey history as one of their own threads. The reason is practical: an advisor who later looks through that history could find a thread they don't remember opening, and this notice keeps it from being a surprise.

**Show the answer.** Present it in CAISey's words. Two parts are left out of the display, namely CAISey's list of follow-up topics and any line about how the information may be used.

**Close with the session link.** The answer's citations go under it, and the session link comes after them. Give the address whole, and describe it as the place where the advisor can read the thread in CAIS together with its sources.

The notice and the link both concern the thread that the first step opened: one says that it is in the advisor's history, and the other says where to read it.